LOIS is Filevine's legal AI assistant. A connector for it is listed in the Claude marketplace at claude.com/marketplace/plugins/lois, and that listing is where it can be added to Claude. The listing describes the connector as a way to ask questions about Filevine matter documents and get answers grounded in them.